Sometimes an agent needs a tool whose logic runs in your own code. Claude Managed Agents, which is in beta, handles this through an exchange of two events: the agent announces the call, then holds until your code answers it. The announcement is `agent.custom_tool_use`, and the answer that must match it is `user.custom_tool_result`. Tools that work this way are called custom tools.